A product manager at a health-software company is sketching several ideas at once: finding patients with missed care, watching for harmful events, and screening trial candidates. She suspects they all begin with the same step of pulling facts out of free-text notes. The README for clinical-note-extract, a skill in Anthropic's experimental Claude for Healthcare plugin, describes the skill in just that role. It calls it "the extraction primitive" that five kinds of work sit on: care-gap detection, adverse-event surveillance, trial-eligibility screening, prior-auth evidence assembly and registry abstraction. The shared step takes notes and a schema of variables and returns one record per note, with values, verbatim spans and explicit nulls. The plugin should not drive patient-care or coverage decisions without qualified human review.